**Timeline of Workshop W3 at Code with Claude 2026**

Workshop W3, "Agents that remember — Memory stores and Dreaming," runs 45 minutes and is summed up in the line "Goldfish to colleague in 45 minutes." Its files are in the `agents-that-remember` folder of the GitHub repository anthropics/cwc-workshops, published as unmaintained sample code that takes no contributions. The workshop proceeds in this order.

**First, the local files.** A participant clones the repository, runs `cd cwc-workshops/agents-that-remember` and `cp .env.example .env`, and puts an `ANTHROPIC_API_KEY` into `.env`.

**Next, access.** The participant's organization must be opted into the research preview. The bootstrap step waits until that has happened.

**Then, the bootstrap.** Running `./scripts/bootstrap.sh` fetches the preview `ant` CLI into `./ant`, sets up or reuses an agent and an environment, and adds three seeded historical sessions to the workspace. The command `source .bootstrap-vars` loads the results, setting PATH, AGENT, ENV and HIST1/2/3.

**Stage one, the problem.** The Managed Agent is shown to be amnesiac from one session to the next.

**Stage two, CMA Memory.** A live store is introduced. This memory store is persistent and resembles a filesystem, and the agent reads and writes it across sessions. Two sessions given the same store have shared memory.

**Stage three, Dreaming.** The last stage consolidates past transcripts.